**Create, List, Get, Update and Archive Service Account (Claude API)**

These five beta Organization endpoints in the Claude API manage an organization's service accounts:

```
POST /v1/organizations/service_accounts
GET  /v1/organizations/service_accounts
GET  /v1/organizations/service_accounts/{service_account_id}
POST /v1/organizations/service_accounts/{service_account_id}
POST /v1/organizations/service_accounts/{service_account_id}/archive
```

In order, the calls create a service account, list service accounts, retrieve one, update one and archive one. All five need an OAuth access token with the `org:admin` scope, and Admin API keys are not accepted.